Kenji runs infrastructure for a medical imaging startup. He opened the firewall for `api.anthropic.com` only, and now wonders what logging in, installing, and connected tools will need. The startup is preparing Claude Code for the HIPAA configuration, the Claude Enterprise setting for organizations that handle protected health information and have a Business Associate Agreement with Anthropic.

He should add these whole hosts over HTTPS on port 443:

| Host | Needed for |
| :- | :- |
| `claude.ai`, `claude.com`, `platform.claude.com` | Sign-in and token refresh |
| `downloads.claude.ai` | The native installer and its updates |
| `mcp-proxy.anthropic.com` | Connectors from claude.ai |

This list isn't complete. Browser sign-in has its own hosts. The Code tab and Cowork in Claude Desktop need additional hosts, and so do update checks for npm and Homebrew installs and features such as plugin installs.